**Old data versus new data during a KMS outage: what survives?**

**Answer:** The two are treated differently on Claude Platform when a workspace has a customer-managed key (CMEK), which is an encryption key held in your own AWS KMS, Google Cloud KMS, or Azure Key Vault.

- **Already stored:** unchanged by the outage. Once the key stops working, Anthropic can't decrypt what it protects until your key management service can be reached again.
- **New during the outage:** records that Anthropic can't encrypt aren't kept.

A longer outage therefore doesn't alter what was stored before it, but it can leave a gap for that period. No one is told about an unreachable service, and restoring access to it is the remedy. You get CMEK through Enterprise Data Controls or Enterprise Frontier Safeguards (beta).